Spend controls for Claude Cowork in an enterprise organization take the form of group-based spend limits. An org-wide setting determines which limit applies across a user's groups, which matters when one person belongs to several of them. An org-level cap also exists, and it overrides individual seat limits. These controls are among the things admins can govern inside the product today.